**Sending more messages after an error**

Being able to carry on after an error result, in the same live session, is a property of the Claude Agent SDK's streaming input sessions. It holds for error results in general but not after a session crash. TypeScript developers should still plan for an exception: if the final response finishes with an error result, iterating over `query()` throws. A try block around the loop lets the program proceed past that point.